To better suit people in time zones outside the United States, one weekly Model Context Protocol (MCP) meeting about agent skills is occasionally moved to an earlier hour. When no such change is made, it begins at 9:00 AM Pacific. The meeting is the Tuesday Working Session of the Skills Over MCP Working Group, which defines how skills are discovered, distributed and consumed through MCP.